**Worked example: two clients in one Claude conversation with Intuit Accountant Suite**

This example follows an accountant who uses the Intuit Accountant Suite plugin from the Claude marketplace. Each step draws on a capability that the plugin's listing describes.

1. The accountant decides which actions need approval. The listing leaves this choice to the user, so the accountant picks the actions that should wait for their sign-off.

2. Working in the first client's books, the accountant asks Claude to categorize and match transactions, then to reconcile the accounts, meaning to check that the records agree. When that is finished, the accountant moves on to closing the books for the period.

3. The accountant asks for reports. The listing names P&L (profit and loss), the balance sheet, and A/R and A/P aging as examples of reports the plugin can run. A/R stands for accounts receivable, money owed to the client, and A/P stands for accounts payable, money the client owes. An aging report groups those amounts by how long they have been outstanding.

4. Without opening a new conversation, the accountant switches to a second client. The same role-based access, meaning access determined by the accountant's role, carries over, and the accountant requests that client's balance sheet.

5. Afterward, the accountant reviews the completed work in the full audit log that the listing describes, a record of the work that was done.